The import from Claude (third-party) stopped asking for confirmation in Claude Desktop v2.42304.0 (2026-10-15) where device management turned it on. After the import, Claude adds local MCP servers and starts those that were on. It installs the desktop extensions and uploaded plugins that the organization allows. Where the organization allows skill creation, it uploads skills that grant tools or declare hooks. Previously, each local MCP server waited for the user to confirm its command and settings. Organizations under the HIPAA restriction get none of these.